**If I run `/pdf-viewer:sign` on an agreement, that gives me a proper digital signature, correct? I was hoping to skip using a separate e-signature tool.**

No. The `/pdf-viewer:sign` command in Anthropic's PDF Viewer plugin (from the anthropics/knowledge-work-plugins repository) places an image of a signature or initials on the page, and that image is purely visual. The plugin's README states that it "is not a certified or cryptographic digital signature." For legally binding e-signatures, the README says to use a dedicated signing service, so you would still need a separate tool for that purpose.